Placement rules for a mid-conversation `role: "system"` message in the Claude API constrain both of its neighbors in `messages`. The entry before it has to be a `role: "user"` message, or an `assistant` message that ends in server-tool use. After it comes either nothing, making it the last entry, or an `assistant` turn. These messages carry operator instructions during a conversation and exist only on supporting models and platforms; Claude Sonnet 5 is not among them.